**A review that stopped two items in**

A pull request for a Claude API integration notes that the model supports the chosen thinking feature and that the budget rules are met. The reviewer asks three further questions. Does the code respect the rules for interleaving? Are turns structured as required? Has caching been considered? All three questions come from the rules of extended thinking on Claude Platform, which cover interleaving, the structure of a turn and caching in addition to budgets and per-model support.